**Each Managed Agents webhook I receive has a `webhook-id` header and also an `id` at the top of the JSON body. Are these two separate identifiers that I should store?**

They are one value sent in two places. The top-level `id` in a Claude Managed Agents webhook payload is the event ID, something like `whe_9d5c1f7e...`, and the `webhook-id` header on that delivery holds the same string. A single column is enough, and a log of the header lines up with a log of the parsed body.

In the Python SDK, the event returned by the beta method `client.beta.webhooks.unwrap()` exposes it as `event.id`. Keep it distinct from the IDs nested under `data`. Those refer to the resource, such as `data.session_id` with a value like `session_01XYZ...`, and the generic `data.id` among them is deprecated.